On Monday, Priyanka writes the announcement for her company's new scheduling feature. On Thursday the service goes down and she has to write the incident update. Her brand guide says "bold and warm", and she wonders whether boldness should be dropped entirely from the apology.

The tone adaptation rule in the brand-review skill of Anthropic's Marketing plugin says it should not. Voice attributes, the traits that define how a brand communicates, remain fixed, and tone dials them up or down according to context. The skill uses her exact pairing as its example. A "bold and warm" brand dials up boldness in a product launch and dials up warmth in an incident response. In the skill's words, "Neither attribute disappears; the balance shifts".

For Priyanka, Monday's post leads with boldness and stays warm, and Thursday's update leads with warmth and keeps some boldness.